A developer at a small online shop wants his email agent to keep track of incoming supplier parcels and show them inside the chat. So far he has the agent print a text list, and he can't decide where "the list of parcels" ends and "the thing on screen" begins.

The UI State and Components Specification, a design document in the email-agent demo of anthropics/claude-agent-sdk-demos, gives the two halves separate names. UI State is persistent, structured data that represents application state, with expenses, packages and tasks as examples. Components are React components that render UI state in the chat interface.

For the shop, the parcel records are UI State: structured data that is kept. The timeline that the owner looks at in the chat is a Component, written in React, which displays those records.